**Q: My Managed Agents session has been queued for ages on a self-hosted environment, with no error. How do I see from Python whether anything is listening?**

Read the environment's queue stats. A session stays queued, without failing, when no worker is connected, so check `workers_polling`:

```python
client = anthropic.Anthropic()

stats = client.beta.environments.work.stats(environment_id)
print(f"workers_polling={stats.workers_polling}")
```

Here `environment_id` is the ID of your self-hosted environment. A value of 1 or more confirms that a worker, the process on your infrastructure that claims sessions, is connected. On the Claude API, make this beta call from your own machine with `ANTHROPIC_API_KEY` set to your Claude API key. The environment key is the worker's credential and isn't the one to use here.